`inferenceVertexBaseUrl`, labeled "Vertex AI base URL" in Claude Desktop on 3P, is a string key available since version 1.2581.0. It holds a Private Service Connect endpoint for organizations that use one. The key is consent-required when a bootstrap server (a server that returns configuration values to the app) delivers it. It is also origin-pinned: a bootstrap-delivered URL must share the origin of `bootstrapUrl`, or the app drops it. Setting `bootstrapOidc` lifts the origin limit, which never applies to values from an MDM profile, the local configuration file or the Enterprise Admin Console.